After an organization updates who receives its billing emails, the compliance activity feed in the Claude API describes the recipients with two counts and a flag. The number of "cc" recipients is in `cc_email_count`, the number of "to" recipients is in `to_email_count`, and `primary_email_set` is the boolean that tells whether a primary billing email exists. All three are optional. The activity type is `billing_emails_updated`, and it can be used as a filter:

```
GET /v1/compliance/activities?activity_types[]=billing_emails_updated
```